**Catching a quietly altered eval**

If a grader or runner script is edited partway through a hill-climb on a Claude app, later scores come from a different eval than the baseline did. The `/claude-api hillclimb` runner makes such an edit visible by halting the round when a file in `_state.json.harness_paths` has changed without review. This is a detection mechanism, blind to anything outside the files it digests, and the actual boundary is the session's allowlist for the runner command. The check is the `--approve-harness` gate, named for the flag the user runs the runner with.